How a trigger or callback works, what lifecycle a subscription follows, what semantics govern delivery, and what ordering is guaranteed for events all need definitions in the Model Context Protocol (MCP). Writing those definitions as specification proposals, called SEPs, is in scope for the MCP Tasks and Events Working Group. Someone looking for the specification on events will find it under the name SEP-3415: Events Extension.